A beta header on the Claude API lets a developer use experimental features and new model capabilities before they become part of the standard API. One example is `managed-agents-2026-04-01`, the header for Managed Agents. It is required for web domain restrictions in that API, meaning the `allowed_domains` and `blocked_domains` lists that control which hosts an agent's `web_search` and `web_fetch` tools can reach.